**`description`: document the output, not only the input**

The `description` of a tool used with Claude API programmatic tool calling should spell out the format of what the tool returns. When it says the tool returns JSON, a supported model such as `claude-opus-5-6` attempts to deserialize and process the result in the code it writes. More detail about the output schema helps the model handle the response programmatically.

```json
{
  "name": "query_database",
  "description": "Execute a SQL query. Returns a JSON list of rows, each with customer_id (string) and revenue (number).",
  "input_schema": {
    "type": "object",
    "properties": { "sql": { "type": "string" } },
    "required": ["sql"]
  },
  "allowed_callers": ["code_execution_20260120"]
}
```